# Idle time keeps counting while cleanup is off

Self-hosted Claude Managed Agents has a housekeeping feature called idle cleanup. It deletes a session's `/workspace` files once the session has been idle for a set time. Every rollback, meaning a return to the release that ran before an upgrade, includes switching this feature off, because on release 0.17.x or earlier and after any database restore it can delete files that are still needed.

Switching it off has a cost. Idle sessions hold on to their files for the whole period, so an operator has to keep an eye on disk space.

Two conditions determine how long the feature stays off, and either one is enough to keep it off. A deployment on 0.17.x or earlier leaves it off until the next upgrade. A deployment that recently restored a database backup leaves it off until its usual idle limit, for example 7 days, has elapsed, counted from the restore.

The pause suspends deletion but does not stop the idle clock. Each day with cleanup disabled still adds to a session's idle time. Suppose that the limit is 7 days and a session sees no activity during a 10-day pause. That session is already past the limit when the limit returns, and its `/workspace` files can be gone within minutes. The same holds for every other session past the limit, so the files worth keeping are copied before the limit goes back.

Disabled cleanup also doesn't protect everything. On Docker Compose, the next upgrade after a rollback deletes the volumes of sessions that were archived, deleted, or lost in a restore, whether or not idle cleanup is on. Those volumes have to be copied ahead of that upgrade.